Every Monday morning, a sales manager at a kitchen remodeling firm wants to see the week's booked visits and where each prospective deal stands. Both views belong to one component of the AI CRM by MakeBox plugin, which is listed in the Claude marketplace. The component is makebox-crm-calendar-sales, and it reviews four kinds of MakeBox CRM data: calendars, appointments, sales opportunities and pipelines. The booked visits fall under calendars and appointments, while the prospective deals fall under sales opportunities and pipelines. One condition applies, which is that the review takes place in an authorized location. Its described job is review, which suits a manager who wants a picture of the week ahead before the team meeting.